A platform lead at a logistics startup moved fact-finding out of his main agent into parallel helper requests, then noticed the final decision step had become slower. He wonders whether the change backfired.

The total time answers that question. In the Claude Cookbook's latency demo from November 2026, built on the Claude Messages API with every request at low effort, three Haiku 5.5 subagents (separate requests, each with its own `messages` array) returned three lookup answers in a median 1.5 seconds. Opus 5.5 answering the same questions in sequence needed 6.8 seconds. The subagents were quicker because they ran in parallel on a faster model. The Opus 5.5 decision step took 4.2 seconds with subagents against 3.1 without, yet the whole task dropped from 9.5 to 5.7 seconds. Results vary with service conditions, so he should time his own pipeline end to end.